Trying Anthropic's example skills in Claude Code begins with telling Claude Code where the plugins come from. This is done by adding a Plugin marketplace, from which sets of skills can then be browsed and installed. The command is entered in Claude Code itself:

```
/plugin marketplace add anthropics/skills
```

Its last argument, `anthropics/skills`, is the name of the GitHub repository being registered as the marketplace.